Jobs for a video-rendering studio's Claude agents run on the studio's own machines, and one afternoon the on-call engineer suspects that work is piling up. She considers writing a small script to peek at the backlog. For self-hosted Managed Agents environments, the Anthropic CLI (`ant`) already has commands that drive and monitor the work queue:

```sh
ant beta:worker poll
ant beta:worker run
ant beta:environments:work stats
ant beta:environments:work stop
```

There are two command groups: `ant beta:worker`, with the actions `poll` and `run`, and `ant beta:environments:work`, with the actions `stats` and `stop`. Both sit under `beta:`, so the CLI sends the right `anthropic-beta` header by itself. The lines above omit flags; appending `--help` to any of these subcommands shows the flags it takes.